**Channel rules in Claude Tag**

A channel rule in Claude Tag attaches a bundle of access to every Slack channel whose name matches a pattern, replacing channel-by-channel setup. If incident channels have names beginning with `inc-`, a rule for `inc-*` paired with an incident-response bundle makes Claude join each new public incident channel and use the bundle's access in it. Only an Owner of the Claude organization can add or remove a bundle on a pattern, or edit the patterns themselves.